**Signing commits is just a nice-to-have for the Computer Use Demo, isn't it? I usually skip it.**

Signing is mandatory. The commit guidelines for the Computer Use Demo in anthropics/claude-quickstarts state that "All commits MUST be signed", and the command they give is:

```bash
git commit -S
```

Three further guidelines cover the message itself. It should be clear and descriptive. It should use present tense, so you write "Add feature" and not "Added feature". It should also reference issue numbers when applicable, for example when your commit relates to a GitHub issue that you opened to discuss a new feature.